Being on the Claude Enterprise plan does not by itself let an organization link private Model Context Protocol (MCP) servers to claude.ai through a tunnel. Nobody inside the organization can switch the feature on in claude.ai, so the request has to go to the Anthropic account team. Once it is granted, a member with the Owner or Primary Owner role sees **Tunnels** in **Organization settings**. This grant, required before any use, is access to MCP tunnels.